`auto_raise` is a nested object in the example response of Get Spend Limit, the Claude API's beta organization endpoint for retrieving a spend limit (a cap on metered spend) by ID. It contains three fields: an `expires_at` timestamp, a `reverts_to` object and a `spend_limit_increase_request_id`.

```json
{
  "auto_raise": {
    "expires_at": "2019-12-27T18:11:19.117Z",
    "reverts_to": {
      "amount": "50000",
      "type": "amount"
    },
    "spend_limit_increase_request_id": "spend_limit_increase_request_id"
  }
}
```